**Q: My LLM judge matched my code grader on every case where both could run. Does that mean it's validated?**

Not yet, although you ran a useful test. Trying an LLM judge (a second model that grades answers) once on cases that code can also check shows whether the two graders agree. Cases with an expected answer of `null` work well for this, since an exact match handles them. Code could grade those cases anyway, however. The judge's real job is free text, where code can't help, and agreement on exact-match cases doesn't prove it reliable there. Before handing it that job, grade a handful of saved answers yourself and compare your grades with its verdicts.